Create Workspace on Google Cloud (Anthropic managed) is called through `claude.googleapis.com`. The URL contains the Google Cloud project, the `global` location and `claudeOrganization/invoke`, followed by the usual `/v1/organizations/workspaces` path. Authentication is a bearer token printed by `gcloud`, sent along with the `Content-Type` and `anthropic-version` headers.

```bash
curl https://claude.googleapis.com/v1/projects/$ANTHROPIC_GOOGLE_CLOUD_PROJECT/locations/global/claudeOrganization/invoke/v1/organizations/workspaces \
    -H 'Content-Type: application/json' \
    -H 'anthropic-version: 2026-10-21' \
    -H "Authorization: Bearer $(gcloud auth application-default print-access-token)" \
    -d '{
          "name": "Workspace Name",
          "display_color": "#6C5BB9",
          "tags": {
            "env": "prod",
            "team": "platform"
          }
        }'
```